`message_start` is the streaming event that carries `input_transformations`, the Claude Messages API's report of dropped or mismatched thinking blocks. The array is a field of that event's `message` object, provided the request sent the beta header `thinking-binding-controls-2026-08-01`. It is repeated in the final `message_delta` event in one situation only: after a server-side model fallback that happened mid-stream. A stream without such a fallback delivers the array once, at the start.